`toolResults`, a `List<BetaContentBlockParam>`, collects the answers to all tool calls in one `BetaMessage` when tools are run by hand with the Anthropic Java SDK's beta API. A stream pipeline fills it: `flatMap` keeps the tool use blocks, `map` turns each into a tool result, and `toList()` gathers them. `callTool` is the application's own method, which takes a `BetaToolUseBlock`, runs the tool and returns an `Object`.

```java
List<BetaContentBlockParam> toolResults = response.content().stream()
    .flatMap(contentBlock -> contentBlock.toolUse().stream())
    .map(toolUseBlock -> BetaContentBlockParam.ofToolResult(BetaToolResultBlockParam.builder()
        .toolUseId(toolUseBlock.id())
        .contentAsJson(callTool(toolUseBlock))
        .build()))
    .toList();
```